**When to use `"alwaysLoad": true`**

`"alwaysLoad": true` in a Claude Code MCP server entry loads that server's tools upfront instead of leaving them behind tool search, the feature that discovers MCP tools on demand. It is meant for a small number of tools that Claude needs on every turn. Each tool loaded upfront has a cost: it consumes context that would otherwise be available for your conversation.